An IT lead at a game studio, Darnell, has a program that fetches company rules from an internal service each time Claude Code launches. On slow mornings the service needs about fifteen seconds, and developers report that Claude Code won't open at all.

The limit being hit is `policyHelper.timeoutMs`, a Claude Code managed setting that controls how long to wait for the policy helper, the executable that computes managed settings. It is an integer in milliseconds, defaulting to `10000`, and it cannot go below `1000`. A run that times out fails just as a non-zero exit would, so at startup Claude Code refuses to start.

Darnell can raise the limit in `managed-settings.json`:

```json
{
  "policyHelper": {
    "path": "/usr/local/bin/claude-policy",
    "timeoutMs": 20000
  }
}
```

For resilience during outages, the helper should serve from its own cache and exit `0`.